**`requiredMinimumVersion` and `requiredMaximumVersion` in Claude Code**

`requiredMinimumVersion` and `requiredMaximumVersion` are two managed settings that Claude Code 2.1.163 added on June 4, 2026. Together they describe an allowed range of Claude Code versions, with one setting for the low end and one for the high end. An installation whose version falls outside that range refuses to start, and it directs the user to an approved version. Running `claude --version` shows which version is installed.